**Shutdown order for the Zoom Meeting SDK on Windows?**

Unsubscribe, destroy services, then clean up the SDK. The Windows Meeting SDK reference in the partner-built Zoom plugin (anthropics/knowledge-work-plugins) shows this as a `CleanSDK()` function. It calls `unSubscribe()` on the video and audio raw data helpers, then `DestroyAuthService(authService)` and `DestroyMeetingService(meetingService)`, and ends with `CleanUPSDK()`. Every pointer is null-checked before use and set to `nullptr` afterward.

```cpp
void CleanSDK() {
    // Unsubscribe from raw data
    if (videoHelper) {
        videoHelper->unSubscribe();
        videoHelper = nullptr;
    }
    
    if (audioHelper) {
        audioHelper->unSubscribe();
        audioHelper = nullptr;
    }
    
    // Destroy services
    if (authService) {
        DestroyAuthService(authService);
        authService = nullptr;
    }
    
    if (meetingService) {
        DestroyMeetingService(meetingService);
        meetingService = nullptr;
    }
    
    // Clean up SDK
    CleanUPSDK();
}
```